**Briefing: data location types and related errors in the beta Workspaces API**

The Claude platform's beta Workspaces API defines several types that concern geography, storage and review of a Workspace's data.

*Inference geography.* `BetaAllowedInferenceGeo` is limited to two strings, `"global"` and `"us"`.

*Privacy settings at creation.* `BetaInferenceDataPrivacyCreateParam` answers two questions: where the Workspace's retained inference data and transcript copies go, and whether Anthropic's human review applies. Null is not valid for any of its members, so an unwanted member is left out of the object.

*Storage alternatives.* A `BetaStorageMember` is a `BetaInternalStorage`, a `BetaExternalStorageMember` or a `BetaNoStorage`. The parameter counterpart, `BetaStorageMemberParam`, is a `BetaInternalStorageParam`, a `BetaExternalStorageMemberParam` or a `BetaNoStorageParam`.

*Transcripts without human review.* When `inference_data_privacy.human_review` is disabled, the organization reviews its own flagged requests. The HTTP 400 error `transcripts_storage_required` reports a request that would leave a Workspace with review disabled and `inference_data_privacy.transcripts_storage` not set to External Storage. For that Workspace, External Storage is the only place where the organization can receive those flagged requests.

*Refused changes.* `BetaWorkspaceChangedConcurrentlyErrorDetails` holds two members. One is `error_code`, fixed at `"workspace_changed_concurrently"`. The other is `field`, of type `BetaWorkspaceChangedConcurrentlyField`, which identifies the request field whose change was refused. `"inference_data_privacy.human_review"` is the one value listed for it, although other values may be returned. The value is a name with no data of its own.